A Control Room URL, a username and an API key are the three details gathered and validated when the `build` skill of the Automation Anywhere Code plugin for Claude is linked to a real Automation Anywhere Control Room tenant. The setup is guided and happens once per machine. The plugin's skill for this step is called `onboarding`.